A `null` value is how the Claude API clears the mark saying that an end customer is eligible for zero data retention (ZDR). Do this once the customer's requests have stopped going out with ZDR, and only if they don't also have Enterprise Frontier Safeguards through you. In Python, replace the user profile ID with your own and reuse the marking beta:

```python
client.beta.user_profiles.update(
    "uprof_...",
    policy_attestations={"efs_edc_20261119": None},
    betas=["platform-efs-attestation-2026-11-05"],
)
```

Success is visible as an absence: the key drops out of `policy_attestations` in the response. The key being nulled is `efs_edc_20261119`.